**Q: I've covered stocks for years and like my valuation in its own workbook. The initiating-coverage skill's valuation step produces a brand-new Excel file, doesn't it?**

A: No, it extends the existing one. In the initiating-coverage skill from anthropics/financial-services, Task 3 (Valuation Analysis) delivers two things: a valuation analysis as a markdown (.md) file, and Excel tabs added to the file built in Task 2 (Financial Modeling). That Task 2 financial model is the prerequisite, and Claude is told to verify that it exists before starting. Task 3 covers DCF (discounted cash flow) and comparable companies, and it produces a valuation and a price target. A separate valuation workbook is not among the listed deliverables, which the skill tells Claude to keep to.